Before renewing interest in a Slack assistant, an operations director called Ngozi wants a number. Has its judgment about jumping into conversations actually improved, and by how much?

Anthropic gave a figure for Claude Tag, its product that adds Claude to a Slack channel. In its announcement of August 13, 2026, Anthropic said Claude is now roughly 30% better at determining when, and when not, to respond proactively. A proactive response is one that Claude gives without being @-mentioned.

The figure covers both directions of the decision, speaking up and staying quiet. Anthropic attributes the gain to wider context: Claude previously saw one message at a time, and after the update it uses context from across the channel, its memory and the standing instructions it has been given. Ngozi should record the number as Anthropic's own claim and as an approximation.